A `.claude/workflows` entry, a `.claude/output-styles` entry, or a `.claude` that is a link can block the resumption of a Claude Security scan. The block arises when the scan had run a `cd` into its `scanRoot`, the working folder now sits above that root, and such an item now stands in the root or a folder between; Claude names the item, says it must be gone first, and stops. Without one, Claude repeats the `cd` in a separate Bash call ahead of the git check and reverses it before any subsequent stop. The rule is in the Claude Code plugin's `continue-scan.md` recipe.